**Diagnosing a GitHub MCP connection that a subagent can't use**

The setup: in Claude Managed Agents (beta), a lead agent delegates to a researcher subagent, and only the researcher declares the GitHub MCP server at `https://api.githubcopilot.com/mcp/`. The Python SDK creates the session:

```python
session = client.beta.sessions.create(
    agent=lead_agent.id,
    environment_id=environment.id,
    vault_ids=[vault.id],
)
```

**Symptom: this call returns a 400 error.** Look at the environment. When it is `limited`, session creation fails if the lead, or any agent in `subagents.predefined_agents` or `workflows.predefined_agents`, declares an MCP server whose host is absent from `allowed_hosts`. Add the host there, or set `allow_mcp_servers` to `true` in the environment's networking, which switches the check off.

**Symptom: the lead has no GitHub access.** This is expected. The lead never declared the server, so it cannot use it, even though `vault_ids` delivers the GitHub credential to the researcher's thread.

**Symptom: the researcher's MCP calls fail to authenticate.** First confirm that a credential for the server is included. Vault credentials are scoped to the session and apply to every thread, so there must be one for each MCP server that any agent uses.

Next compare the credential's `mcp_server_url` with the agent's `mcp_servers[].url`. Before matching, both are normalized: scheme and host are lowercased, and default ports and trailing slashes are removed.

| Difference between the two URLs | Match |
| --- | --- |
| Host casing | Yes |
| Default port written out | Yes |
| Trailing slash | Yes |
| Different path | No |
| Different subdomain | No |
| Non-default port | No |

A credential for `https://api.githubcopilot.com/mcp` matches the researcher's URL, because only the trailing slash differs.